One generic retry wrapper handles all failures in a fintech startup's loader for Claude Code transcripts. On a week-long refactoring session it hammers one request forever, and on another it gives up and restarts from page one. Very large sessions can produce two errors on the Compliance API's local session messages endpoint (Claude Enterprise, sessions on users' machines), and they call for opposite reactions.

| Response | Retry? |
| --- | --- |
| 400 saying the page is too large to read | No |
| 429 with `error.details.error_code` of `transcript_read_server_busy` | Yes |

The 429 does not mean the organization exceeded a rate limit. Wait the number of seconds in the `retry-after` header, then send the identical request, including the same `page` value if it had one. Resending the 400 request is wrong; if it used `order=desc`, read the session oldest first from its first page.